**Removing a file from the Claude Files API**

When a stored file is no longer wanted, a client of the Claude Files API removes it by sending a DELETE request to `/v1/files/{file_id}`. The `{file_id}` part of that path names the particular file being removed. This request is the operation that the API calls Delete File.